**Q: What's in a roadmap from `/legal-clinic:research-start`, section by section?**

The template for the research-start skill, in the legal-clinic plugin of Anthropic's claude-for-legal repository, states the jurisdiction and practice area under the title. These sections follow:

- Seed documents to read first, meaning matching files the supervising attorney uploaded for the clinic
- Statutory starting points (UNVERIFIED), listed with VERIFY flags
- Case law areas to investigate, given as areas, not cases
- Administrative / regulatory sources, if applicable
- Secondary sources (for framework, not citation)
- Search terms, with Westlaw queries
- Uncertainty flags

If no seed documents match the issue, that section says so and the roadmap proceeds to primary sources.